**No prompt appeared, yet the call succeeded**

An IT administrator, Kofi, has set up an internal MCP server so that staff sign in through the company identity provider. While testing, he calls a tool that needs more permission than his token had. On other servers he is always asked to confirm at this point, but here the call simply proceeds, and he wonders whether a check is broken.

This is the expected behavior of the MCP Inspector. Step-up authorization obtains a token covering the held scopes plus the newly required ones. Ordinarily the CLI asks `Proceed with step-up authorization? [y/N]` and the web client opens an **Additional permissions required** dialog. Enterprise-managed step-up instead re-mints silently, with no prompt.

Enterprise-managed authorization is switched on per server with `oauth.enterpriseManaged`, and it signs in at the enterprise IdP configured in Client Settings.